**400 after moving a repo between two of our GitHub organizations**

*Nothing was renamed, only transferred, yet my Claude Tag Bundle update says `repository_renamed`. Wrong error?*

That error covers your case too. In the Claude Tag API, a beta for Claude Enterprise organizations only, Update Bundle Repositories returns `400` with `repository_renamed` when your list names a repository that was renamed. A repository transferred to another connected GitHub organization can produce the same error. The recovery is identical for both. Read the response's `error.details.current_names` field, which maps each former name to the current one. Replace the outdated entries in your list with those current names, then send the request again. A refused update stores nothing, so resend the full list you intended.